**Q: So `onUserJoin` in the Zoom Video SDK hands me a list of users rather than one, and I subscribe to each person's video in a loop?**

Yes, that is how the Linux bot example in the partner-built Zoom plugin (anthropics/knowledge-work-plugins) handles it. The callback receives an `IVideoSDKVector<IZoomVideoSDKUser*>*`. The bot walks it with `GetCount()` and `GetItem(i)`, takes each user's video pipe (the object through which another user's stream is received), and subscribes at `ZoomVideoSDKResolution_720P`, passing `videoDelegate`, the object that handles the frames.

```cpp
void onUserJoin(IZoomVideoSDKUserHelper*, IVideoSDKVector<IZoomVideoSDKUser*>* users) override {
    for (int i = 0; i < users->GetCount(); i++) {
        IZoomVideoSDKUser* user = users->GetItem(i);
        IZoomVideoSDKRawDataPipe* pipe = user->GetVideoPipe();
        pipe->subscribe(ZoomVideoSDKResolution_720P, videoDelegate);
    }
}
```